**`MAX_REMINDERS` and why a limit exists**

`MAX_REMINDERS`, set to 3 in Anthropic's Python example, stops an agent loop from asking a quiet Claude agent for progress updates indefinitely. The guidance is to quit after two or three reminders if the turn stays quiet. The reminders are turn-scoped system messages (beta `mid-conversation-system-clear-at-2026-08-21`) placed after tool results, and Claude Sonnet 5.5 can read frequent text after tool results as a prompt injection.

```python
MAX_REMINDERS = 3

if quiet_steps >= QUIET_LIMIT and reminders < MAX_REMINDERS:
    ...  # append the reminder
```

In that check, `quiet_steps` counts silent steps and `reminders` counts reminders sent.